`--max-idle` controls how long the `ant` CLI worker for self-hosted Claude Managed Agents (beta) waits while a session is idle. When the time passes, `ant beta:worker run` exits, and `ant beta:worker poll` moves on to the next work item. The default is `60s`, and `0` turns the timeout off. Idle time with a `requires_action` stop reason is not counted. A poller that uses an `--on-work` script ignores the flag.

```bash
ant beta:worker run --max-idle 0
```